Kwame, a graduate student, has read that he can switch Claude to a manual setting so it asks before touching his Google Drive. He searches his conversation for the switch and finds nothing. His message box shows two options, **Chat** and **Cowork**, and he started in **Chat**.

The setting he's after is **Permission mode**, and its absence is expected. When the message box shows **Chat** and **Cowork**, a conversation begun in **Chat** doesn't have **Permission mode**. There, Claude follows the Google Drive connector's **Tool permissions**, the per-tool settings for what Claude may do.

Kwame can review them by going to claude.ai/customize/connectors/yours, selecting **Google Drive**, and finding **Tool permissions**. Tools that make changes start at **Needs approval**, and leaving them there is how he approves each change in **Chat**.